You can tell Anthropic about a Claude Code problem without leaving your session. If you've run into an issue that the known troubleshooting steps don't address and want it reported straight to Anthropic, type `/feedback` inside Claude Code. It's also worth checking the Claude Code GitHub repository to see whether the issue is already known.